**Does an added instruction stay outside the cache forever?**

No. On the Claude API request where a new system instruction is first appended, it sits after the cache breakpoint. By the next turn it is a fixed part of the history, so the breakpoint can be shifted beyond it, by hand with `cache_control` or by automatic caching, and the instruction is served from cache like other turns. This applies to ordinary mid-conversation system messages (`role: "system"` inside `messages`). It excludes the beta turn-scoped kind with `clear_at: "next_user_message"`, whose blocks cannot carry `cache_control`.